**The front-end piece of Linked billing**

Your back end begins a customer's approval with `auth.claude.com` after it receives a click from the customer's browser. That click needs a control in the part of your product that handles billing or integrations, and you don't have to design it: the HTML, the colors and the logo are ready for copying. The control is the "Link your Claude organization" button of Linked billing, a beta feature under Claude Platform OAuth.